**The `developer` role and custom authorization in Managed Agents 0.20.0**

The `developer` role in self-hosted Claude Managed Agents 0.20.0 can set session metadata, and its holder can use that to pose as someone else. This matters if you have a service that trusts session metadata in headers or agent tokens; in that case, keep the role only for people you trust. Deployments with their own authorization service have another task: update its rules and your settings. Otherwise the server doesn't start, or the rules allow more than you intend.